Stepping back to an earlier page with `before_id`, or limiting results to chosen projects with `project_ids[]`, is not possible when a Claude Enterprise organization lists all of its chats through the Compliance API. Either option requires the List chats request to be scoped to particular people. That scoping is the user-filtered form, which is selected by passing 1–10 `user_ids[]` values and always sorts by `created_at`.